A book-club app asked Claude to pull a review page and check a member's reading list in one go. The app has returned the list, and its parser expects the next reply to open with prose.

It opens with the page. In a Claude API turn mixing a server tool (run by the API) with a client tool (run by the app), the API attaches the client `tool_result` blocks to the still-open assistant turn, runs the deferred server tool or resumes paused code execution, and lets Claude continue. For a server tool Claude called directly, the next response starts with the result block answering the previous response's `server_tool_use` `id`. New content and a fresh `stop_reason` follow.

For `web_fetch`, the first block has type `web_fetch_tool_result`, and its `tool_use_id` equals the earlier `srvtoolu_` ID. The `server_tool_use` block is not repeated, so the parser matches by ID across both responses.